At a pension fund's research desk, analysts retype figures from annual-report bar charts into spreadsheets, because the developer's text-scraping script only returns paragraphs and skips every graph. The PDF support feature of Claude Platform removes that step. The developer hands Claude the report through the Messages API and asks about any part of it: running text, pictures, charts or tables. Financial report analysis, including charts and tables, is one typical use. Others are extracting key information from legal documents, helping translate documents, and converting a document's information into a structured format, which is what the analysts' spreadsheets need. All active Claude models can process PDFs, `claude-opus-5-6` among them. The file goes in a `document` content block, followed by a `text` block carrying the question, such as a request to tabulate revenue by segment.